A debugging session with Claude that has run for many turns carries a cost even before it fills the context window: the longer a conversation becomes, the more response quality degrades. If it keeps going, it can also outgrow the window. Replacing the early turns with a short server-written summary eases both pressures at once. On the Claude API this beta capability is called compaction.